Priya handles the budget at a marketing agency that manages client accounts in GoHighLevel. A colleague wants to add a messaging plugin for Claude now and maybe other MakeBox plugins later, and Priya asks whether each one means paying for a separate plan.

The listing of the Conversations & SMS for GoHighLevel plugin on the Claude marketplace answers her directly: one MakeBox plan covers all the tools and all MakeBox plugins for GoHighLevel. "All the tools" refers to the full MakeBox set for GoHighLevel, which the listing describes as more than 700 actions across contacts, calendars, deals, workflows, invoices and other areas. By MakeBox's account, then, the agency needs a single plan for the conversations plugin and for any other MakeBox plugin for GoHighLevel.